A plugin marketplace declared in a repository's settings files isn't registered right away: Claude Code waits until after the workspace trust dialog. The same declaration in user or managed settings takes effect with no such wait. Both timings describe `extraKnownMarketplaces`, the key for registering missing marketplaces. The organization's allowlist check runs on its own schedule, ahead of network and filesystem operations, and comes from the managed key `strictKnownMarketplaces`.